# Decision guide: how to handle a Claude skill, based on where it came from

Each skill in claude.ai and the Claude desktop app is a directory of instructions, scripts, and resources, with a `SKILL.md` file that tells Claude when to activate the skill and what to do. Claude loads it dynamically for a specific task. How you handle a skill depends on how it reached you.

## It came from the directory

You get these skills by browsing claude.ai/customize/skills and selecting **Add** on one that isn't in your list. Stick to trusted sources when installing. Directory skills are view-only, which means you can use them but can't edit their contents.

- **It works as it is:** use it.
- **You want different behavior:** look for **Download** in the skill's menu. If the option is there, download a copy, make your changes, and upload the result as your own skill.

## Someone shared it, or you uploaded it

Neither kind is reviewed by Anthropic. Because the skill's instructions and any bundled scripts run as part of your conversation, open it and read its `SKILL.md` and files before you use it. A modified copy of a directory skill that you upload falls into this group too.

## It came inside a plugin

A skill bundled in a plugin follows the plugin's state: it turns on when the plugin turns on and off when the plugin turns off. Manage it from the plugin's page, which you reach through your plugins list at claude.ai/customize/plugins/yours.